A manual deployment of an MCP tunnel stack needs, among other values, the hostname that proxy routes sit under and the secret the stack uses to dial in. On Claude Platform (MCP tunnels research preview), open the tunnel in the Claude Console to find both. The hostname has the form `abcd1234.tunnel.anthropic.com` and is listed as **Domain**. The secret is listed as **Token**: reveal it with the **Show token** eye icon, then copy it with the copy icon into the stack's secret store. Both fields appear under **Connection**.